**Limiting how many agentic turns a Python agent takes**

A developer who wants an upper bound on agentic turns in a Python Agent SDK run supplies that bound as an integer. The option that receives it is `max_turns` in `ClaudeAgentOptions`, and it holds `None` when nothing is passed. The example caps a `query()` call at five turns.

```python
import asyncio
from claude_agent_sdk import query, ClaudeAgentOptions


async def main():
    options = ClaudeAgentOptions(max_turns=5)
    async for message in query(prompt="Create a Python web server", options=options):
        print(message)


asyncio.run(main())
```